**AWS account or your own machine: picking a session's sandbox**

Each session in Claude Managed Agents on Amazon Bedrock (beta) needs a place for its tools to execute, and you name that place with an ARN instead of calling an environments API, which Bedrock lacks. For tools on your own hardware, take the self-hosted environment ARN of your Bedrock project. For tools inside your AWS account, take the ARN of an AgentCore Runtime or of one of that runtime's endpoints. Whichever you pick goes into the session creation request as `environment_id` (`EnvironmentID` in Go and C#, `environmentID` in PHP, `environmentId` in Java).